**New to this. I assumed the Zoom Video SDK on Windows always draws participant video for me, so there's just one way to display it. True?**

No, there are two distinct rendering paths, and both begin at an `IZoomVideoSDKUser`, the object that represents a participant. The first is the Canvas API, reached with `GetVideoCanvas()`. It is SDK-rendered, meaning the SDK draws the video into your window. The second is the Raw Data Pipe, reached with `GetVideoPipe()`. It is self-rendered, meaning your code receives the frames and draws them. The singleton hierarchy guide in the partner-built Zoom plugin (anthropics/knowledge-work-plugins) labels them Path A and Path B.

```cpp
user->GetVideoCanvas()->subscribeWithView(hwnd, aspect, resolution);  // SDK-rendered
user->GetVideoPipe()->subscribe(res, delegate);                       // self-rendered
```